Seeing how buyers and third parties have viewed or downloaded documents is supported on advisor-side deals, while submitting or proposing due diligence questions is supported on buyer-side deals. Both belong to the transaction-management side of a Claude connector for Intralinks' dealmaking platform, listed on the Claude marketplace as the Intralinks DealCentre AI MCP server.